**Q: I write hooks for a Claude Code plugin and noticed mine never hears the log line sec-default emits when it overrules me. Why is that line routed around my plugin?**

The sec-default mod sends that held-verdict notice past the user tier, the tier where plugins a person installs sit; this is covered by its `ui.log` row. The reason lies in how the engine nests hooks. The notice is raised while sec-default's own `tool.check` hook is running, so a hook of yours that heard it would run inside that hook. The Claude Code engine leaves a hook out of whatever is raised from inside it, so sec-default skips the user tier for this line and your hook is not called for it.